**When the `app.downloadFile` promise rejects**

`app.downloadFile`, the method in `@modelcontextprotocol/ext-apps` 1.1.2 or later that an MCP App (an MCP server's interactive UI in Claude) uses to save files, reports failure in two ways. A result with `isError: true` covers a refusal by Claude, a user cancellation, Claude closing the dialog, or a download Claude couldn't start. Any other failure rejects the promise, and the error's message and `code` show the cause. In TypeScript:

```ts
try {
  const { isError } = await app.downloadFile({
    contents: [
      { type: "resource", resource: { uri: "file:///shopping-list.csv", mimeType: "text/csv", text: "item,quantity\nmilk,2\n" } }
    ]
  });
} catch (error) {
  console.error(error); // read the message and code
}
```